An outside attacker who wants an AI agent to obey their commands can plant malicious instructions by two routes: through user input, or through external sources that the agent reads. The first route is called direct injection and the second indirect injection. Anthropic's "Zero Trust for AI Agents" guide groups both under one name, prompt injection, and lists it among the current threats to agentic systems.